**Analyzing literature and data with Claude**

A person may come to Claude needing a review of the literature, an analysis of their data, or a computational workflow carried out. All three fall under the same goal, which is to analyze literature and data. Of the Claude products, the one that runs this work in Claude is named Claude Science.